**One prompt file, two commands: stdin or flag?**

A system prompt saved on disk can feed either a new Managed Agents agent or a new session, but copying the technique from one `ant` command to the other sends a path instead of the prompt. When creating an agent, `system: "@./prompts/researcher.txt"` goes in the stdin body of `ant beta:agents create`, because its `--system` flag passes the path unchanged. When creating a session, a stdin `agent.system` goes out as literal text, so `ant beta:sessions create` needs `--agent '{type: agent_with_overrides, id: ..., system: "@./prompt.txt"}'`. Both are `@file` references in Anthropic's CLI.